**Fields in a Retrieve a Message Batch response**

Retrieve a Message Batch (`GET /v1/messages/batches/{message_batch_id}`, Claude API beta reference) has an example 200 response with ten top-level fields: `id`, `archived_at`, `cancel_initiated_at`, `created_at`, `ended_at`, `expires_at`, `processing_status`, `request_counts`, `results_url` and `type`. The value of `type` in that example is `"message_batch"`. An excerpt:

```json
{
  "id": "msgbatch_013Zva2CMHLNnXjNJJKqJ2EF",
  "created_at": "2024-08-20T18:37:24.100435Z",
  "type": "message_batch"
}
```